Eight questions structure a first-pass look at trademark confusion. Do the marks resemble each other in sight, sound and meaning together? Are the goods or services similar? Where does each side sell, how sophisticated are buyers, and how strong is the prior mark? Is there evidence of intent or of actual confusion? Is either user likely to expand into the other's lane (bridge-the-gap)? Each gets a flag showing both sides and the uncertainty, never a verdict, under the `/ip-legal:clearance` skill in Anthropic's claude-for-legal repository.